**`"enabled": false` on a browser toolset member**

Setting `"enabled": false` for a member in the `configs` of `browser_toolset_20260801`, as in `"hold_key": {"enabled": false}`, removes that member from the definition Claude receives. It is not a guarantee that Claude will never name the member, and the browser use tool makes no such promise for its supported models, which include `claude-opus-5-5` and `claude-sonnet-5-5`. Your executor, the application code that runs browser calls, therefore still has to answer a call to a disabled member, and the answer is an error result.